**macOS commands for `/mnt/memory`**

*Exact commands, please, to prep a Mac so a self-hosted Claude Managed Agents worker (beta) can mount memory stores. Reboot needed?*

No reboot is needed. With administrator rights, run these in order, replacing `"$USER"` if another account runs the worker:

```bash
sudo mkdir -p /System/Volumes/Data/mnt/memory && sudo chown "$USER" /System/Volumes/Data/mnt/memory
printf 'mnt\tSystem/Volumes/Data/mnt\n' | sudo tee -a /etc/synthetic.conf
sudo /System/Library/Filesystems/apfs.fs/Contents/Resources/apfs.util -t
ls -ld /mnt /mnt/memory
```

Inspect `/etc/synthetic.conf` for an existing `mnt` line before the `printf` command, and run that command just once. The `apfs.util -t` call builds the link immediately. In the final listing, line one should end in `/mnt -> System/Volumes/Data/mnt`, and line two should name the worker's user as owner of `/mnt/memory`.